Hannah manages software costs at a publishing house and wants to count how many asks for extra spending went through automatically. In the Claude API's beta Spend Limit Increase Requests resource, the resolution of a spend limit increase request makes that split. It is `auto_approval` when the request was approved automatically under the organization's auto-approval setting. It is `decision` for every other resolution, which covers an approve or deny call to the API, an admin's action in claude.ai, or an action by Anthropic.

To get her number, Hannah counts the `auto_approval` resolutions. She should not read `decision` as "a colleague said yes", because it includes denials and actions by Anthropic. The type that carries this distinction is `BetaSpendLimitIncreaseRequestResolution`.